Claude for PowerPoint can add a data point to a slide that the user has selected. An example request is "Add a data point about how AI is reducing fraud losses for neobanks specifically." Claude puts the new bullet in the correct text box, matches the existing formatting, and changes nothing else. It also tells the user where it sourced the additional data.